"Test Auto mode checks on one device" is the procedure that administrators of Claude Desktop on 3P with Amazon Bedrock follow to confirm that the model provider reviews Claude's actions. They start at the step **Start a Code session in Auto mode** and repeat the test for each model that users can select. It passes when the diagnostic report shows a `verdict` line and no `no_verdict` line. The test should be done before Claude Code's built-in safety check ends on February 16, 2027.